**Q: On my laptop, pressing `y` accepts Claude Code dialogs. On my newly set up desktop it doesn't. Both are on a recent version, so why the difference?**

An older keybindings file on the laptop is the likely cause. Before Claude Code v2.1.280, the defaults also bound `y` to `confirm:yes` and `n` to `confirm:no`. If you ran `/keybindings` to create `~/.claude/keybindings.json` before v2.1.280, both bindings were listed in the file, and they keep working until you remove them.

Look in the laptop's file for these two lines:

```json
"y": "confirm:yes",
"n": "confirm:no"
```

Deleting them ends the behavior. From v2.1.280, the defaults are Enter for `confirm:yes` and Escape for `confirm:no`.